Amira's billing agent pre-approves a set of custom tools, but she wants a human check on refunds and wants one retired tool shut off completely. She has been considering confirmation logic inside each handler.

The `permission_policy` field in the Claude Agent SDK covers both needs. It is TypeScript-only and requires Agent SDK v0.3.301 or later. With `always_ask`, `allowedTools` stops approving that tool's calls, so they can reach her `canUseTool` callback, the function that decides on a call. With `always_deny`, Claude's calls to the tool are blocked.

```typescript
mcpServers: {
  billing: {
    ...billingServer,
    tools: [
      { name: "issue_refund", permission_policy: "always_ask" as const },
      { name: "legacy_export", permission_policy: "always_deny" as const }
    ]
  }
}
```

`billingServer` is the object returned by `createSdkMcpServer()`. In `auto` or `plan` permission mode, the auto mode classifier can still approve some `always_ask` calls unless she explicitly sets `destructiveHint: true` in the refund tool's annotations.